**In the continuation prompt people paste around for Claude, there's a `[previous_response]` bit. Do I send those brackets literally?**

No, it's a placeholder. The sample prompt for Claude 4.6 and later models reads:

```text
Your previous response was interrupted and ended with [previous_response]. Continue from where you left off.
```

Replace `[previous_response]` with the partial response you saved before the Messages API stream broke, and send the result as a user message in a new request. With the Python SDK, where `partial` holds the saved text:

```python
client = anthropic.Anthropic()

prompt = (
    f"Your previous response was interrupted and ended with {partial}. "
    "Continue from where you left off."
)

with client.messages.stream(
    model="claude-opus-5-6",
    max_tokens=1024,
    messages=[{"role": "user", "content": prompt}],
) as stream:
    for text in stream.text_stream:
        print(text, end="", flush=True)
```

Don't use this prompt for streams with structured outputs or strict tools; resend those requests instead.